A Ruby chatbot for a bike-rental shop has two bugs. Calling `.text` on every item of Claude's reply sometimes crashes with `NoMethodError`. The developer's fix, `if block.type == "text"`, stops the crash, but now the bot prints nothing.

Both problems come from the shape of a response in the Anthropic Ruby SDK. `message.content` is an array of polymorphic block objects, meaning the entries belong to different classes: TextBlock, ThinkingBlock, ToolUseBlock and others. Calling `.text` on an entry that is not a TextBlock raises `NoMethodError`, which explains the crash. The `.type` of a block is a Symbol, so a comparison with the string `"text"` never matches, which explains the silence. With `message` as the result of `client.messages.create`, the working guard compares against `:text`:

```ruby
message.content.each do |block|
  puts block.text if block.type == :text
end
```